**Half our archive is ancient .doc and .xls files. I assume Claude's Microsoft 365 connector only opens modern Office formats?**

It opens the older ones too. Through the Microsoft 365 connector, Claude reads Word, Excel, and PowerPoint files, including the older `.doc`, `.xls`, and `.ppt` formats. It also reads PDFs and plain text files such as `.txt`, `.csv`, and `.json`.

Where the files are stored matters. Claude can read these file types in your OneDrive, and it can read them in SharePoint if you connected a work or school account. A personal Microsoft account doesn't include SharePoint. One exception among Microsoft's apps is OneNote, which the connector doesn't support.